**Which effort level choices persist in VS Code**

Picking `max` effort in the Claude Code VS Code extension affects just the session you are in. Every other effort level is remembered as the default for the model you set it on. The selection is made with the **Effort** control, which appears in the model picker for models that support it. To reach the picker, or to change to a different model, click the name of the current model at the bottom of the prompt box or type `/model` there.